**Q: Wasn't Warp designed as an AI agent tool from day one?**

It wasn't. Warp launched in 2021, at a time when, as Anthropic's Warp case study puts it, the terminal hadn't seen meaningful investment in three or four decades. The team's first goal was to improve the fundamental UI of the terminal. AI capability came afterward, as language models became readily available, and it arrived in steps. Warp added natural-language-to-shell-command translation and a chat assistant panel, and then "agent mode." The case study describes agent mode as one of the first command-line agents with direct terminal access for running commands and reading files.